**Q: We're on Foundry. After updating Claude Desktop, an older Code conversation says the model isn't available. What changed, and how do I get going again?**

Type this command in that conversation:

```
/model default
```

Claude Desktop v18.19841.1 (2026-12-01) changed the model defaults for third-party (3P) deployments on Foundry. The name `opus` came to mean Opus 5.5 instead of Opus 4.6, unless an entry in `inferenceModels` has `anthropicFamilyTier` set to `opus`. In the same release, new Foundry sessions with no `inferenceModels` started on Sonnet 5.5. The `/model default` command is the fix for an older Code conversation that reports its model as unavailable.